# Handover note: our Managed Agents definitions live in files

You are inheriting two agents on Claude Managed Agents (beta). The support-triage agent is managed with `ant apply`, which applies an agent definition kept in a file. The changelog agent is managed with the Terraform provider. Both will need a new model at some point, and each tool reacts differently to a change made around it.

**Support-triage (`ant apply`).** Edit the `model` object in the agent's file. If anyone updates this agent by another route, such as an SDK call, the next `ant apply` refuses to run.

**Changelog (Terraform).** Edit the `model` object in the agent's resource. An update made elsewhere lasts only until the next `terraform apply`, which changes the model back.

**What the object contains.** Write the new model's ID and each setting you decided on, such as `effort` or `inference_geo`. Support-triage runs in fast mode, and an omitted `speed` becomes `"standard"`, so set `speed` to `"fast"` if the new model supports fast mode. Put any prompt changes and advisor changes (the advisor is a second model an agent consults) into the same update.

**What the apply leaves behind.** A successful update creates a new agent version, and these stay on the old version until you move them:

- version pins used when creating sessions
- scheduled deployments
- other agents that list the updated agent

Our triage service also overrides the model in its session-creation code. That code needs the new model and its settings written in separately, because the agent's file doesn't control it.

If these agents ever move to Amazon Bedrock, expect parts of this process to differ.